# How to Review IP, Data and Exit Terms with /review-contract

The `/review-contract` skill in the legal plugin of Anthropic's knowledge-work-plugins repository analyzes a contract clause by clause against an organization's negotiation playbook. Invoke it as follows:

```
/review-contract <contract file or URL>
```

The steps below follow what the skill tells Claude to examine in three areas. Qualified legal professionals should review the results before anyone relies on them.

1. **Sort out who owns the intellectual property (IP).** Each party should keep its own pre-existing IP. Review ownership of IP developed during the engagement and the scope of any work-for-hire provisions.
2. **Read the grants.** For licenses, look at scope, exclusivity, territory and sublicensing rights. Open source considerations belong here too, as do feedback clauses, which grant rights in suggestions or improvements.
3. **Establish the data roles.** Determine whether a Data Processing Agreement or Addendum (DPA) is required and how controller and processor are classified. Review sub-processor rights and notification obligations, security requirements and audit rights, and purpose limitation.
4. **Check breach timing and transfers.** The skill cites 72 hours as the GDPR breach notification timeline. The cross-border transfer mechanisms it names are SCCs, adequacy decisions and binding corporate rules.
5. **Map the duration.** Note the initial term, renewal terms, auto-renewal provisions and notice periods.
6. **Test the exits.** Ask whether termination for convenience is available, with what notice period and early termination fees. For termination for cause, find the cure period and what constitutes cause.
7. **Follow what happens after termination.** Data appears in two places in the guidance: deletion or return obligations under data protection, and data return among the effects of termination. Transition assistance, survival clauses, and the wind-down period and obligations complete the review of these clauses.